Before building a volunteer scheduling app as a claude.ai artifact, a nonprofit's part-time web person asks what she will still have to install and configure after the starter script runs. In Anthropic's web-artifacts-builder skill, that script is `scripts/init-artifact.sh`, and it produces a fully configured project. It includes:

- React and TypeScript, set up via Vite
- Tailwind CSS 3.4.1 with the shadcn/ui theming system
- Path aliases configured with `@/`
- More than 40 shadcn/ui components, pre-installed
- All Radix UI dependencies
- Parcel configured for bundling through a `.parcelrc` file

She runs it like this:

```bash
bash scripts/init-artifact.sh <project-name>
```

Because styling, components and bundling are already in place, she can go straight to editing the generated files, which is the second step of the web-artifacts-builder workflow.